Omitting `container` from a resume request has a concrete cost in a manual Claude API loop. When a code execution turn stops with `stop_reason: "pause_turn"` (the server-side loop's iteration limit was reached) and the next request lacks the last `container.id`, the turn continues in a new container. Files that were written before the pause are gone. Passing the most recent ID you received as `container` keeps the resumed turn in the sandbox that holds them.